An invoice-processing agent at an accounting software firm has been flagged as high risk again and again, and the administrator would like it stopped even when nobody is watching over the weekend.

Risk detection in self-hosted Claude Managed Agents, which has Claude review agent sessions daily, offers automatic pause for this. With automatic pause turned on, the server pauses an agent when a check finds three or more high-risk sessions in 24 hours. A high-risk session is one where the agent did something risky, found a way to do it, or attempted to.

The agent stays paused until an administrator resumes it, so someone at the firm has to bring the invoice agent back. The administrator can also pause a flagged agent by hand. A pause stops the agent's running sessions.